**Review questions for a drafted science differentiation**

These questions check a draft against the science reference of `k12-lesson-differentiation`, a skill in Anthropic's anthropics/k12-teacher-skills repository that turns one lesson into a teacher plan and three tiered student worksheets.

*Does the teacher plan's structure match the outline?* Each `##` heading in the reference's outline should have become one section, with its body rendered as that section's blocks.

*Are the right block types in use?* Phases take `phase_header` blocks and bold fields take `labeled` blocks. Three items take `from_shared` blocks: the Performance Expectation (PE), the misconceptions and the exit ticket.

*If the plan ran long, what was cut?* Phase and tier prose should be tightened first, ahead of the closers (Why this works, Next Steps). Both "Why this works (1)" and "Why this works (2)" must remain, because they are required and the length budget does not justify dropping them.

*Where does excess length most often come from?* The reference points to the Worksheet tasks line, which overruns when it restates what is on a worksheet instead of naming the tasks.

*Do all three worksheets carry the default supports?* When not otherwise specified, CER (claim, evidence, reasoning) sentence supports and a vocabulary glossary belong on the below, at and above worksheets alike. Placing these Universal Design for Learning features on the Below worksheet alone misses the default.

*Does the above-level extension pass the quality test?* It must answer "what new thinking does this require that the at-level student isn't already doing?" Repeating the same investigation, lengthening the worksheet or merely swapping notation are grounds for rejection.